**Staying on Opus 5.5 after the default Opus began requiring data retention**

Data retention became a requirement of the default Opus model in Claude Code on December 21, 2026, when version 2.1.354 changed that default. The change carried an exception: it was worded as applying unless your organization is confirmed for zero data retention with the model. Anyone who wanted to keep using Opus 5.5 was told to set an environment variable, `ANTHROPIC_DEFAULT_OPUS_MODEL`.